**Why does batch processing store my data at all?**

*New to Claude here, so forgive the basic question. I send a pile of prompts as a batch and get answers back later. Why does anything need to sit on a server?*

The "later" is the reason. The Message Batches API works asynchronously: it creates a batch from your Messages requests, processes each independently, and lets you poll for status and fetch results after processing ends. Your inputs need somewhere to wait until they are processed, and the outputs need somewhere to wait until you collect them.

Server-side storage of both inputs and outputs is therefore required until the batch completes and its results are retrieved. The data is held for up to 29 days after batch creation, and you can delete a batch after processing.